`client.messages.batches` is the Anthropic Python SDK interface to the Claude Batch API. Its `create` method takes a `requests` list whose entries pair a `custom_id` with `params`. Its `retrieve` method exposes `processing_status`, which you poll until it equals `"ended"`. Its `results` method then yields one item per request, matched by `custom_id`; read `res.result.message` only when `res.result.type` is `"succeeded"`. Below, `params` is a dictionary of request parameters.

```python
batch = client.messages.batches.create(
    requests=[{"custom_id": "CLM-009", "params": params}]
)
while client.messages.batches.retrieve(batch.id).processing_status != "ended":
    time.sleep(10)
for res in client.messages.batches.results(batch.id):
    if res.result.type == "succeeded":
        print(res.custom_id, res.result.message)
```